After a compaction event, Claude Code re-loads instruction files, and an `InstructionsLoaded` hook (the event for `CLAUDE.md` and `.claude/rules/*.md` loads) sees the value `"compact"` for those loads. The other four causes a hook can see are `"include"`, `"path_glob_match"`, `"nested_traversal"`, and `"session_start"`. All five arrive in the hook's JSON input under the field that states why the file was loaded, `load_reason`.

```json
"load_reason": "compact"
```